A chat that runs for many turns carries more of the model's past reasoning on Claude Haiku 5.5 than it did on Claude Haiku 4.5. The older model retained only the most recent turn's thinking blocks, whereas the newer one leaves blocks from previous turns in context, where they count as input tokens. Plan for this even when requests don't set `thinking`. The feature that removes the older blocks is thinking block clearing.